**Q: How do I make every session started by `claude remote-control` use one settings file?**

Pass the file with `--settings`, an option that Claude Code 2.1.321 (November 9, 2026) added to `claude remote-control`:

```
claude remote-control --settings <file>
```

The settings in that file are applied to each session the command starts. Be careful about editing the file while the command is running: once the file changes, no new session starts until you restart `claude remote-control`. If new sessions stop starting right after you touched the settings file, stop the command and launch it again.